A tester tries the sign-up bot for a weekend sailing course. She types "My name is Alice." and then "What's my name?", and the bot cannot say. The developer finds that his code builds a fresh one-item list for every request.

Since the Claude API is stateless, a multi-turn chat in the Anthropic Python SDK keeps one list and adds two entries per turn. The user entry goes in before the API call, and the assistant entry goes in after it.

```python
messages = []

def send(user_message: str) -> str:
    messages.append({"role": "user", "content": user_message})
    response = client.messages.create(
        model="claude-opus-5-6",
        max_tokens=16000,
        messages=messages,
    )
    assistant_message = next(
        (b.text for b in response.content if b.type == "text"), ""
    )
    messages.append({"role": "assistant", "content": assistant_message})
    return assistant_message
```

The second request now carries the introduction and the reply to it, so the follow-up can be answered with "Alice."